One Claude API cost lever is switched on before the rest and never switched off afterward. It earns that position by reducing the price of repeated input while leaving the quality of the output untouched. Input hygiene, loop hygiene, output hygiene and batching follow it, and the tradeoff levers such as effort and model choice come later still, all with it remaining active. That first and permanent lever is prompt caching.